**Q: What does the finished document look like when Anthropic's `/vendor-review` skill is done? I want to know if it matches what our leadership expects.**

The skill, from the Operations plugin in anthropics/knowledge-work-plugins, uses a Markdown output template. It opens with the vendor name, the date and the review type, which is New, Renewal or Comparison, and then a short summary:

```markdown
## Vendor Review: [Vendor Name]
**Date:** [Date] | **Type:** [New / Renewal / Comparison]

### Summary
[2-3 sentence recommendation]
```

After that 2-3 sentence summary recommendation, the `/vendor-review` template continues with six more sections in this order: Cost Analysis, Risk Assessment, Strengths, Concerns, Recommendation and Negotiation Points. Cost Analysis and Risk Assessment are tables, while Strengths, Concerns and Negotiation Points are bulleted lists.